Advice from another model pays off below the lead model's tier, down to a floor. That observation matters when the model executing a Claude app's task is genuinely weak, since an advisor then has a chance of being worth its cost. In an eval-driven cost-reduction search, where teams of models are usually not pursued, a genuinely weak executor is one of the documented exceptions that warrant a multi-model topology preflight.